Option registries, config-file parsers and CLI flag tables are the ground truth for which options exist, while documentation only says what was intended and cannot serve as the inventory. In scope are options read at runtime from a config file or from flags; an environment variable or runtime command that writes to one of the same internal variables gets noted as a precedence source for it. This scoping belongs to the Configuration Interaction Audit, stage 3 of the Claude Security plugin's attack-surface-analysis skill.